**When I have a question about some code, I go find whoever wrote it. Is that still the first move on the Claude Code team?**

Not as Fiona Fung described it at Code w/ Claude SF 2026. Fung, Director of Engineering for Claude Code and Claude Cowork, said that since all of the team's pull requests were assisted by Claude, "Who made this change?" was no longer a sufficient question. The new norm was to go a level deeper and work out what you actually need to know. You might be looking for who caused a regression, for an expert to answer a customer question, or for context on a decision. You then put that question to Claude first and consider whether Claude can answer it directly, with more data and context.